After a build folder went missing on a laptop, a developer at a robotics company wants to reconstruct a colleague's Claude Code session. She expects a retrieved record to prove which files changed on disk.

Compliance API session transcripts for Claude Enterprise will show her the conversation. Both local transcripts (sessions on users' machines) and remote ones (sessions in the cloud) carry user prompts as `text` blocks, assistant responses as text output only, and tool calls with their results. A Compliance Access Key with `read:compliance_user_data` retrieves them.

The limit matters for her question. A local transcript shows what Claude was asked to do and what it returned, not what occurred on the device. She can read the prompt, the tool call, and the reported result, but the transcript does not serve as a record of the laptop's actual state.